The Claude API skill, shipped with Claude Code, can add prompt caching to an existing integration. When it ran on the code that produced Anthropic's caching measurements, it placed three explicit cache breakpoints, which are markers for where a cached prefix ends. One went on the system block. The other two went on the user side of the conversation, one on each of the two most recent user turns.